**Q: I deployed our first ever device profile to Claude Desktop, just an announcement, and now WSL sessions are blocked and shell commands in Code can't reach the network. Did I break something?**

Both are known effects of a first profile. The release notes for Claude Desktop v5.1231.0 (2026-11-10), which added the `organizationAnnouncement` key, warned about them. A computer's first device profile blocks WSL sessions, and that holds for any device profile, not only one with an announcement.

The network cutoff applies on computers where settings were made in Setup. There, the first profile also stops network access for Code's shell commands on macOS and Linux. Access stays off until `coworkEgressAllowedHosts` is set, and the place to set it is Setup.